**Worked example: finding the last steps of Claude Academy's "Introduction to evals"**

Priya has been working through "Introduction to evals", a course on evals (evaluations) offered by Claude Academy at academy.claude.com. She has finished the first part, "Before launch", and wants to know what remains.

**Step 1: She checks the outline.** The course is split into three parts, and two are still ahead of her. They are "After launch" and "Quiz and next steps".

**Step 2: She counts the remaining lessons.** "After launch" contains a single lesson, titled "Evals in production: CI, batch, and drift". It is the last lesson before the quiz.

**Step 3: She sets aside time for the quiz.** The "Course quiz" sits in "Quiz and next steps" and has a listed length of 10 minutes. Its label reads "Quiz 1 of 1", which tells her that the course has no second quiz. The 10-minute figure belongs to the quiz alone, so she plans separate time for the production lesson.

**Step 4: She looks at what follows.** On the quiz page, the "Previous lesson" link names "Evals in production: CI, batch, and drift", and "Up next" names "Completion badge".

Her remaining path has three items in a fixed listing order: the production lesson, the 10-minute course quiz and the completion badge.